Headstart, an AI-native software development company, uses multiple AI models but defaults to Claude for most coding tasks. Anthropic's case study on Headstart says the company went all-in on Claude after the release of Claude 3.5 Sonnet, attracted by its performance and user experience. Co-founder Nicole Hedley put it this way: "When Sonnet 3.5 launched, I once again defaulted to it."